**Sixteen ad concepts from one product URL in QuickDesign**

Sixteen ad concepts can be generated in parallel from one product page with a single QuickDesign CLI command. Each concept that completes lands in the output directory as a JPEG named after the concept, following the pattern `<dir>/<concept>.jpg`, provided that `-o <dir>` was passed. QuickDesign calls this batch mode Advantage+, and the command that starts it is `ad-creator advantage-plus --product-url [--brand-kit] [--wait] [-o dir]`.